**How can I tell that the agent refused a turn in Claude Managed Agents?**

Look at the `session.status_idle` event, which the session emits when the agent has nothing more to do. Check two fields on it, `stop_details` and `stop_reason`, and count the turn as refused if either has the type `refusal`. The names are `stopDetails` and `stopReason` in Java and PHP, and `StopDetails` and `StopReason` in C# and Go.

Be aware of one limit: a refusal that comes with no details can look just like a normal end of turn. Claude Managed Agents is in beta, and refusal handling is one of the things to put in place before moving an agent to a new model.